**The subagent extract and where it goes**

A subagent extract is the one-line finding returned by a nested Claude API messages loop. Placing it in the orchestrator's opening message means the orchestrator, the parent loop, never has to call the bulky tool. In this Python example from the Claude Cookbook, `subagent` is a helper that runs the nested loop and returns the finding, cost, peak input tokens and turn count.

```python
extract, sub_cost, sub_peak, _ = subagent(
    "Call search_precedents (state CA, type collision) and report the row count "
    "and median payout in one line.",
    {"search_precedents"},
)
opener = f"Precedents (from subagent): {extract}"
```